**Q: Full list of integrity flags in Claude for Manufacturing's data-consolidate?**

There are eight, each recorded by name in a row's `integrity_flags` when a check fails after the join:

- `sign_convention` and `mixed_sign`, for the signs of quantities on `sales_orders` and fulfilment rows
- `end_before_start` and `duration_mismatch`, for times on `downtime_events`
- `ncr_part_differs` and `ncr_dated_before_wo`, for nonconformance records on the `ncrs` tab
- `future_timestamp`, on any tab, for a created, last-modified or transaction date after the run time
- `units_conflict`, on any tab, for two units on one key

The list comes from the join-keys reference of the data-consolidate skill in Anthropic's Claude for Manufacturing plugin. One row can carry several of these flags.